**Empty `allowedHttpHookUrls` and `httpHookAllowedEnvVars` in `managedSettings`**

```json
{
  "allowedHttpHookUrls": [],
  "httpHookAllowedEnvVars": []
}
```

In the Agent SDK's `managedSettings` option, both empty lists take effect unless the administrator defines `hooks` or enables a plugin. The first prevents HTTP hooks from running, except for URLs that another settings source lists. The second limits HTTP hook headers to environment variables that another settings source lists. Claude Code v2.1.309 or later, or TypeScript Agent SDK v0.3.309 or later, is required, and Claude Code can ignore these keys on an administrator-managed machine unless embedding hosts may add policy.